`CMA_GIT__MAX_CONCURRENT_TRANSFERS` is the environment variable behind `git.max_concurrent_transfers`, which sets how many Git requests a self-hosted Claude Managed Agents server carries at the same moment. The number applies to one server. It defaults to `32`, and the smallest value that the setting accepts is `1`. It counts simultaneous requests, not bytes, which `git.max_push_bytes` and `git.max_session_transfer_bytes` limit.